Twenty-four tools, all sharing the `square_` prefix, make up the tool list of one accounting plugin for Claude. Two have revenue mappings in their names (`square_get_revenue_mappings` and `square_remove_revenue_mapping`), two are listings of locations and catalog (`square_list_locations` and `square_list_catalog`), and the set also holds `square_onboarding_assess`, `square_setup_accounts` and `square_status`. The plugin is NumbersGame MCP Square, also called Numbers Game – Square, which books clients' Square sales into QuickBooks Online or Xero.